**Picking up an MCP task after a client restart**

A Model Context Protocol client can crash or restart while a batch job or CI pipeline is still running as a task on the server. To resume polling afterwards, it needs the identifier of that task to have survived the interruption. For this reason the MCP Tasks extension requires clients to keep each `taskId` in durable storage, a step known as persisting task IDs.